# Decision guide: which Anthropic Ruby SDK version does an admin tool need?

An internal tool that manages an organization through the Admin API should require the anthropic-sdk-ruby release that introduced the newest feature it uses.

**Reading rate limits.** Pagination on the organization rate limit list endpoints came in 1.68.0 (2026-09-01). Version 1.72.0 (2026-09-18) added `group`, which has a `display_name`, and deprecated `group_type`, so new code should read `group`. For workspace rate limits, `include_inherited` and `source` require 1.74.0 (2026-09-28).

**Compliance settings and user profiles.** Version 1.68.0 added organization compliance settings to the Admin API. It also put `external_user_onboarded_at` on user profiles and allowed sorting the profile list with `order_by=name`.

**Usage reporting.** Claude Tag category and user breakdowns reached usage reports in 1.69.0 (2026-09-04). Per-user usage and cost reports in Admin API analytics came later, in 1.75.0 (2026-09-30).

**Credentials.** A tool whose credential covers several workspaces can use the `workspace_id` request option from 1.69.0, the release that also lifted the Managed Agents vault refresh token limit to 8192 characters.

**Enterprise administration.** Version 1.75.0 made the Organization API endpoints generally available. It added Claude Enterprise analytics, spend limits, and RBAC (role-based access control) groups and roles to the Admin API, together with Plugins, Plugin Marketplaces and the removal of a plugin's org-wide installation setting.

**Listing spend limits.** This is the case that is easy to get wrong. Spend limits appeared in 1.75.0, but the list spend limits endpoint shipped in 1.76.0, released on the same date, 2026-09-30.